Arms 2 and 3 of the three-arm protocol share a setting and differ in the harness under test. Both run the project's eval with `drop_block`, the Claude API behavior that drops `thinking` blocks invalidated by edits to earlier content on preserved-thinking models such as Claude Fable 5.2. Arm 2 exercises the harness before any migration fix, and Arm 3 exercises it after the fixes. In this experiment `drop_block` is set through the eval runner's configuration, never through production code.